Teams that had adopted schema-conformant responses during the beta were given a transition period in which the beta header could still be sent. New Claude API integrations had a simpler path from January 29, 2026, with no beta header required for structured outputs on Claude Haiku 4.5, Claude Opus 4.5, or Claude Sonnet 4.5. The format setting also changed location in the request.

```text
output_format  ->  output_config.format
```

The parameter once called `output_format` had moved to `output_config.format`.